Fields unknown to the Anthropic Ruby SDK remain readable on the objects it returns from the Claude API. Pattern matching such as `obj => {prop: prop}` destructures known fields, while an undocumented property is fetched by putting its name, as a symbol, in square brackets. Given `message`, the return value of `anthropic.messages.create`, the lookup is:

```ruby
puts(message[:my_undocumented_property])
```

The general form is the `obj[:prop]` syntax, which all parameter and response objects support.